**Internal, external or no storage**

Three storage variants appear in the types of the beta Workspaces API on the Claude platform: internal storage, external storage and no storage. In parameter form they are `BetaInternalStorageParam`, `BetaExternalStorageMemberParam` and `BetaNoStorageParam`, and the union of them is `BetaStorageMemberParam`. Without the `Param` suffix they are `BetaInternalStorage`, `BetaExternalStorageMember` and `BetaNoStorage`, which together form the union `BetaStorageMember`.